**Q: What goes in the multi-agent-swarm plugin's settings file?**

The multi-agent-swarm plugin for Claude Code keeps its settings in `.claude/multi-agent-swarm.local.md`. The YAML frontmatter has seven fields: `agent_name`, `task_number`, `pr_number`, `coordinator_session`, `enabled`, `dependencies` (a list) and `additional_instructions`. The sample in the plugin-dev toolkit's `real-world-examples.md` starts like this:

```markdown
---
agent_name: auth-implementation
task_number: 3.5
pr_number: 1234
coordinator_session: team-leader
enabled: true
dependencies: ["Task 3.4"]
additional_instructions: "Use JWT tokens, not sessions"
---

# Task: Implement Authentication

Build JWT-based authentication for the REST API.
```

Below the frontmatter, the markdown body holds the agent's task assignment. In the sample, that body continues with sections for requirements, success criteria and coordination notes.